Four steps make up the workflow of the portfolio-monitoring skill in Anthropic's anthropics/financial-services repository. Step 1 is to ingest the portfolio company's financial package. Step 2 covers the extraction of key performance indicators (KPIs) and variance analysis. Step 3 is to flag and summarize, and Step 4 is trend analysis.